**Q: `strict: true` sounds like a linter setting. What actually goes wrong on the Claude API if I leave it off?**

The risk is malformed arguments reaching your code. Without strict mode, a model such as `claude-opus-5-6` might send a value of the wrong type, such as the string `"2"` where your function expects the number `2`. It might also leave out a field that your schema marks as required. Either mistake breaks the function being called and surfaces as a runtime error.

Strict tool use exists to close that gap. Setting `strict: true` on a tool definition makes Claude's inputs for that tool follow your JSON Schema, so your functions receive correctly typed arguments. The guarantee holds when the response's stop reason is `tool_use`.